**When an MCP client should not fall straight back to `name`**

Falling back to `name` is the normal behavior when a Model Context Protocol (MCP) object such as a `Prompt` has no `title` to display. Specification 2026-07-28 carves out one type from that fallback, namely `Tool`. A client showing a tool without a `title` should first check for another label and, if it exists, prefer it to the tool's `name`. That higher-priority label is `annotations.title`.